Skiers ask a resort's app things like "is chair four open?" The assistant runs on Claude Sonnet 5 with a sprawling system prompt of trail maps, lift rules and rental prices, and the logs show it reasoning before many of these easy answers.

That reasoning is adaptive thinking, on by default on Claude Sonnet 5 in the Claude API. Large or complex system prompts can make thinking blocks appear more often than a developer wants. The triggering is steerable, so the developer can add guidance to the prompt:

```text
Thinking adds latency and should only be used when it will meaningfully improve answer quality, typically for problems that require multistep reasoning. When in doubt, respond directly.
```

Measure the effect of this change on performance. For the resort, that means checking harder questions too, such as planning a day for a mixed-ability family.